**Q: Claude Platform OpenTelemetry tracing went GA. What can I actually trace now?**

Anthropic listed three capabilities with the general availability of OpenTelemetry tracing on the Claude Platform. First, you can trace Message Batches API requests. Second, you can follow tool use into your MCP servers, so tracing extends to the servers that handle those tool calls. Third, you can track token usage and errors by end user, which lets you see which end user the tokens or the errors belong to. The generally available release covers the Claude Platform, including Claude Platform on AWS and Claude Models on Google Cloud (Anthropic managed).